If prompt and response text from `POST /v1/chat/completions` started showing up at your OpenTelemetry destination, the cause could be a Claude Platform change from December 15, 2026. On that date API tracing was extended to this endpoint, the Claude API's OpenAI-compatible one, using the `anthropic.chat.completions.create` span. The prompts and responses of those requests went to destinations configured with the Full content setting.